Five skills divide up the email work handled by one Claude marketplace plugin. Calls to the email API go to `resend`, terminal operation goes to `resend-cli`, and templates made with React components go to `react-email`. Spam, bounce and authentication questions belong to `email-best-practices`, while systems that act on inbound mail belong to `agent-email-inbox`. The plugin that ships all five is Resend.